# Worked example: moving a plugin eval from mocked to real MCP servers

Consider a Claude Code plugin named `my-plugin` that declares two MCP servers, `tracker` and `github`. Its suite has a mock for one tool, `evals/mocks/tracker/create_issue.md`, a Markdown file whose body is returned to Claude in place of the real service's answer.

**First run, defaults only.**

```bash
claude plugin eval .
```

The mocked `create_issue` tool works with no `--allow-tools` grant, because Claude Code pre-approves mocked MCP tools. It likewise pre-approves read-only tools that a case lists in `allowed_tools`, drawn from `Read`, `Glob`, `Grep`, `Skill`, `Agent`, `TodoWrite` and the task tools (`TaskCreate`, `TaskGet`, `TaskList`, `TaskUpdate`, `TaskStop`). The `github` tools have no mock files, so Claude can't use them.

**Second run, real `github`, mocked `tracker`.** Two things are required: starting the server and granting its tools by name, in the form `mcp__plugin_<plugin>_<server>__<tool>`.

```bash
claude plugin eval . --allow-real-servers --allow-tools "mcp__plugin_my-plugin_github__*"
```

`--allow-real-servers` launches the servers that have no mock files, so `create_issue` still answers from its file.

**Third run, everything real.** `--mocks off` starts all servers the plugin declares, and each one's tools need a grant.

```bash
claude plugin eval . --mocks off \
  --allow-tools "mcp__plugin_my-plugin_github__*" "mcp__plugin_my-plugin_tracker__*"
```

Two cautions apply. Real server processes run as you, outside the run's sandbox. Also, if the plugin contains a mod, that mod can permit a call beyond your grants unless Claude Code's built-in guard stops it.